Developers building on Claude, and what the direction of model capability means for them, were the stated concern of one session on the program of Anthropic's Code with Claude event. According to the listing, the session would also cover where the curve of capability is heading, given the description's assertion that frontier models are quickly becoming more capable. That session carried the title "The Capability Curve."